`switch-agent-mode` is a skill in the AI Agents for GoHighLevel plugin from MakeBox. It switches a GoHighLevel AI agent on, off or to suggestion mode, after a check that the agent is ready to talk to customers. The skill is meant for requests that use words such as turn on, activate, launch, go live, publish, pause or stop.